**Q: How do I decide whether a prompt needs Claude's extended thinking?**

Let your prompt evaluations decide. Extended thinking gives Claude time to reason before it responds, but thinking tokens are charged and latency goes up, so the choice should rest on measured results. The Claude Academy course "Claude with Google Cloud's Vertex AI" recommends this order:

1. Write and test your prompt without extended thinking first.
2. Run evaluations to measure accuracy.
3. Work on optimizing the prompt if the results fall short.
4. Consider enabling extended thinking if the results still don't meet your standards after those optimization efforts.

A prompt that already meets your standards at step 2 or 3 gives you no reason to pay for thinking tokens.